**Q: top_k. Where does it still work with Claude?**

In one narrow case. All three of these conditions have to hold:

- The request uses Claude API version `2023-06-01`.
- The model is Claude Opus 4.6, Claude Sonnet 4.6, Claude Opus 4.5 or Claude Haiku 4.5.
- The request runs without thinking.

Under those conditions `top_k` takes any value of 0 or more. Turn thinking on for one of those four models and the same field produces a 400 error. Claude 4.7 and later models and Claude Mythos Preview return a 400 error for `top_k` on `2023-06-01` too, and version `2026-10-21` doesn't accept it for any model.